**Add user profile is missing: use the API, then dedicate the workspace**

**Add user profile** may be unavailable in the Claude Console when you set up a customer for Enterprise Frontier Safeguards (EFS). Create the user profile with the API instead. Do this before dedicating a workspace to the customer, since the **Use this workspace exclusively for one of your customers** checkbox needs at least one user profile. Ask your Anthropic account team if the checkbox is missing even then.